For a kite-surfing school's chat assistant, a developer defines `get_weather` with a required `location` parameter. Students often write only "What's the weather?", and she must decide which model family to build on.

Claude models differ when a prompt lacks a required tool parameter. Claude Opus is much more likely to recognize the gap and ask for the value. Claude Sonnet might ask, especially when prompted to think before outputting a tool request, but it might also infer a reasonable value. Claude, particularly Claude Sonnet, could send this:

```json
{
  "type": "tool_use",
  "id": "toolu_01A09q90qw90lq917835lq9",
  "name": "get_weather",
  "input": { "location": "New York, NY", "unit": "fahrenheit" }
}
```

If a follow-up question matters, Claude Opus is the likelier fit, and with Claude Sonnet a think-first prompt helps. The behavior isn't guaranteed, especially for more ambiguous prompts and for less capable models.